To keep report assembly efficient and reproducible, and to keep data flowing correctly from input files to the finished report, Claude is told not to copy and paste manually. Each input has its tool:

```
Read tool:  [Company]_Research_Document_[Date].md     (Task 1)
Read tool:  [Company]_Valuation_Analysis_[Date].md    (Task 3)
XLSX skill: [Company]_Financial_Model_[Date].xlsx     (Task 2 with Task 3 tabs)
DOCX skill: task4_charts/chart_XX.png                 (Task 4)
```

The DOCX skill also saves the result as `[Company]_Initiation_Report_[Date].docx`. Both the instruction and its rationale belong to Task 5 of the initiating-coverage skill in Anthropic's anthropics/financial-services repository.